**The `agent.custom_tool_use` event and its permission check (Claude Managed Agents beta, Ruby)**

`agent.custom_tool_use` is the session event through which an agent asks your Ruby application to run a custom tool, meaning a tool your own code executes. The event carries an `evaluated_permission` value, and that value has to be read before anything else happens. With `ask`, the call needs confirmation first, and only afterwards may the tool run. With `deny`, the application does two things less than usual: it skips execution, and it sends no `user.custom_tool_result` back for that event.